**Which AWS roles Claude Tag can connect**

Only IAM roles in the commercial AWS partition can be connected to Claude Tag through federated agent access, so a role that lives in AWS GovCloud or AWS China won't work. An organization also gets one connection per role, which rules out connecting the same role a second time. The admin identifies the role in the connection's **Role ARN** field, using the form `arn:aws:iam::<account>:role/<name>`.